# Decision guide: where a Claude Code setting should live in the Enterprise Admin Console

An Enterprise Admin Console setting for Claude Code can be set for the whole organization or in a group's policy. How the two combine depends on the kind of setting.

**You want a deny rule nobody can remove.** Put it in the organization-wide JSON on the **Claude Code** page. Lists such as `permissions.deny` are added together across the organization and policies, so a group policy can't subtract the rule.

**You want a different single value per group.** Set it in the policy. A single value comes from the highest-ranked policy that sets it.

**You want different MCP allowlists per group.** Write each `allowedMcpServers` list in full, because the entire list is taken from the highest-ranked policy that sets it. The console's list also replaces any `allowedMcpServers` list in a computer's managed settings. In that case, copy the computer's entries over, write each local server as `serverCommand` (once one exists, `serverName` no longer matches a local server), and omit a `serverUrl` of `*`, which opens every remote server.

**You want one group to have extra plugin marketplaces.** Most console fields in a policy replace the organization-wide value, but **Plugin marketplaces** lets a policy add to the organization's list for its group instead.

**You want to restrict marketplaces in JSON.** `blockedMarketplaces` takes marketplace sources; an entry consisting of just a name blocks nothing. `strictKnownMarketplaces`, also a list of sources, needs Claude Code 2.1.359 or later, as do `autoMemoryEnabled` (applied when `false`) and `claudeMd` (text). Messages go in `companyAnnouncements`, a list of text.